**Say a machine ran well most of the day but is broken down at the moment of export. It shows as poor on the floor map even with a good OEE, correct?**

Correct. In the floor view of Claude for Manufacturing's daily-production-report skill, a schematic that colours machines by OEE (overall equipment effectiveness), a machine that is currently down is always shown as poor, whatever its OEE for the day. It is printed as down since its start time, for example *"down since 02:20"*, and never with a zero duration such as *"down 0 min"*, because an ongoing outage has a null duration. The rule exists so that a down machine is not coloured green because the day's average was fine.